**Design note: extending and observing Claude for M365**

*Context.* Our staff will use Claude for M365, the Claude add-ins for Excel, PowerPoint, Word, and Outlook. This note separates the features that widen what Claude can do for users from the features that give admins visibility.

*Extending Claude.* Connectors and Skills are the extension features in Claude for M365. They supply Claude with context from outside and with task recipes that can be reused. Teams that ask for either of those should be directed here.

*Observing usage.* For enterprise admins, Claude for M365 provides observability in three forms, and each relates to a different question we expect to be asked.

- A request for an audit record relates to OpenTelemetry audit.
- A request to understand how the add-ins are being used relates to usage analytics.
- A request about cost relates to spend tracking.

*Where the audit trail goes.* Our platform team already runs an OpenTelemetry collector and would like the add-ins' audit data to arrive there. Claude for M365 allows this: an admin configures a custom OpenTelemetry collector, and the audit trail is then routed to that self-operated collector. The setup is documented with its configuration keys and a span reference, which the platform team should consult when doing the work.

*Decision.* We will route the audit trail to the platform team's collector, use usage analytics and spend tracking for adoption and cost questions, and answer requests for external context or repeatable tasks with Connectors and Skills.